**When the words of a ticket hide its intent**

Ticket routing with Claude depends on finding the intent of a support message, the thing the customer wants done or answered. Some messages obscure it. Three situations are known to carry a risk that Claude misclassifies a ticket: the need is expressed indirectly, the customer's dissatisfaction overshadows the actual problem, or several issues arrive in one interaction. A particular business might face others of its own. The first and third situations call for different kinds of information in the classification prompt.

An indirect request lacks an explicit question. The message "I've been waiting for my package for over two weeks now" reads as a complaint, yet it might be a request for order status. The prompt needs to show how such wording maps to an intent. Real customer messages of this kind, each labeled with its underlying intent, provide that mapping. For intents that differ only in nuance, the prompt should also say what distinguishes them, so that Claude can carry the distinction over to tickets that the examples do not cover.

A ticket with several issues has the opposite problem, because it offers too many candidate intents. Suppose a customer reports a duplicate charge, mentions a failed installation and asks when an order will ship. Each intent might be plain on its own, but Claude might have difficulty deciding which is the primary concern. The prompt closes that gap by clarifying how intents are prioritized. If a company ranks payment problems above installation problems and shipping questions, writing that order into the prompt helps Claude rank the three extracted intents and identify the charge as the main concern.